**Which input requests Claude Code can serve for an MCP task**

An input request that Claude Code can't serve costs the whole task, because Claude Code responds by asking the Model Context Protocol (MCP) server to cancel it. Where the session runs therefore matters to what a server puts in `inputRequests`. To put a question to a person in an interactive terminal session, the method is `elicitation/create`. The other method, which works outside the cloud but isn't dependable in cloud sessions and claude.ai chats, is `roots/list`.